Claude Security, a beta feature for Claude Enterprise accounts, is turned on by an admin in the admin console at claude.ai/admin-settings/claude-security. Admins then control access by configuring capabilities in custom roles. Those capabilities determine which RBAC (role-based access control) roles can create Projects, the unit of access control and billing in Claude Security, and who can view, triage, or manage all Projects.